`$RUNNER_TEMP/claude-security-verdict` is the file in which the Claude Security GitHub Action, Anthropic's vulnerability scanner for CI, records its verdict. The file consists of `key=value` lines. The key `verdict` is either `pass` or `fail`, and the keys `findings`, `critical`, `high`, `medium` and `low` hold counts of the findings in the verdict. A line reading `findings=0` does not, on its own, show that the scan was clean.